Before choosing a cloud platform client for a Rust project that will create agents and environments with Claude Managed Agents (beta), check whether that client has the methods at all. Most of the risk lies in assuming that every cloud client in the `anthropic` crate offers calls like `client.beta().agents().create(params)`. Only the AWS and Google Cloud clients do, and their module paths are `platforms::aws` and `platforms::google_cloud`.